To record to the cloud with the Zoom Video SDK for Linux, the class to look for is `IZoomVideoSDKRecordingHelper`; for live streaming over RTMP, it is `IZoomVideoSDKLiveStreamHelper`. The API reference in the Zoom plugin for Claude maps other features to helper classes in the same way. Phone dial-out belongs to `IZoomVideoSDKPhoneHelper` and live transcription to `IZoomVideoSDKLiveTranscriptionHelper`. Chat messaging uses `IZoomVideoSDKChatHelper`, and screen sharing uses `IZoomVideoSDKShareHelper`. Controls for video and the camera sit in `IZoomVideoSDKVideoHelper`, with controls for audio in `IZoomVideoSDKAudioHelper`.